Hold off on moving hosts or removing the old install of an MCP tunnel in Claude Enterprise until its replacement is proven, unless the old install qualified for early removal. The replacement is built by running the complete Helm or Docker Compose setup as another install of the existing tunnel, with the new certificate option and any replica count that keeps pods and hosts at three or fewer. The proof required is passing the setup page's tool call test.